Most of what goes into a clinical trial protocol already exists inside the company, in its documents and its prior clinical data on the drug. That is why a team using Claude for protocol drafting attaches those files, with personal health information left out, and has Claude write from them. Outside material, namely comparable trials and guidance from the FDA, is what Claude consults for reference while it drafts.